Cost planning for a long Claude chat might assume that a smaller model can write the summaries while Claude Opus 5.6 handles the replies. That split isn't available when the Messages API summarizes automatically at a token trigger. Whichever model the request specifies also performs the summarization, and no option exists to swap in another. The restriction is one of the current limitations of threshold compaction (beta).